**A 400 error after forcing a tool call on the Claude API**

A request that tries to force a tool call gets a 400 error when it targets one of eight models: Claude Opus 5.6, Claude Opus 5.5, Claude Sonnet 5.6, Claude Sonnet 5.5, Claude Fable 5.2, Claude Fable 5.1, Claude Mythos 5.2 or Claude Mythos 5.1. None of them accepts forced calls. A setting like the one below produces the error on these models, because the cause is a `tool_choice` type of `tool` or `any`.

```json
{ "tool_choice": { "type": "tool", "name": "get_weather" } }
```